The Claude Ship agents, announced by Anthropic on November 23, 2026 for pull requests in GitHub repositories, have eligibility limits. They aren't available to organizations with zero data retention, the HIPAA configuration, or customer-managed encryption keys. A further limit applies to Claude Approvals, the agent that applies a team's approval policy: organizations with FERPA or Access Transparency settings can't start it.